**Status of identity provider control in WAG**

Identity provider control over which agents get access is in beta for workload authorization grants (WAG), the Claude Managed Agents feature that lets an agent call an MCP server under its own identity. Integration details come through the access request. Name your provider when you request access for your organization at https://claude.com/form/workload-authorization-grants.